The earlier conversation of a desktop Code session goes to whichever provider the terminal uses when someone picks that session up again from the command line. This applies to sessions from both desktop modes: Claude Desktop on third-party (3P) and standard Claude Desktop with its claude.ai sign-in. The tool that does the resuming is Claude Code in the terminal, which shares the `~/.claude/` transcript folder with **Code** in each mode.